**Removing a channel from Claude Tag**

Removing a channel from Claude Tag, the feature in which Claude works as a teammate in Slack, is a permanent action. The removal deletes two things that belong to the channel: its sessions and its memory. No undo exists. Claude Enterprise organizations that automate channel management with the beta Claude Tag API should plan for this before they let a script remove channels.